A game studio's tools engineer sent in a level-design plugin through the Claude Console form some time ago. Returning to it, she finds the entry still there with a button offering to pull it back, and she isn't sure whether to keep using that form.

The Claude Console form for plugin submissions to Anthropic's directory is no longer supported, and the developer portal is now where listings are submitted. Because her submission shows a **Withdraw** button, she can move it herself:

1. Open **Plugin submissions** in the Claude Console.
2. Select **Withdraw** on the submission.
3. Submit the plugin again at claude.ai/directory/manage from a claude.ai account on a paid plan.

These steps apply only when the button is present. A submission without it is moved by emailing `directory@anthropic.com`.